**Questions from a developer adding async tools to a Claude Messages API loop**

*My loop already handles ordinary tools. Does that code still apply?*

It does for calls that finish right away. The application reads such a call from its `tool_use` block and returns the answer formatted as a `tool_result` block. Async tools add a second path for slow work: the call first gets a running result, the work continues in the background, and the final output follows as a late result. This path needs a model that supports async tools and a loop that calls the API itself, since the SDK's tool runner doesn't support them.

*My program printed `Claude stopped early: max_tokens`. What happened?*

The response came back with the stop reason `max_tokens`, which cuts an async tool loop short. Raise `max_tokens` in the loop and run the program again.

*Is that the only stop reason to plan for?*

No. `refusal` is another stop reason that ends the loop early, and code that runs async tools should have handling for it as well.

*What happens to background work after an early stop?*

The application has to end it. Add any final results that weren't sent to `messages`, stop the running work, and close each open call with a result like this one in Python:

```python
{
    "type": "tool_result",
    "tool_use_id": tool_use_id,
    "content": "api: This tool call was stopped before it finished. Its outcome is unknown.",
    "status": "failed",
}
```

The content begins with what identifies the work, here the package name `api`. No request is sent at this point. These results matter once `messages` is saved and the conversation is sent again later.